**`excludedCommands` compared with `allowUnsandboxedCommands`**

`excludedCommands` and `allowUnsandboxedCommands` are both properties of the `sandbox` option in the TypeScript Agent SDK, and both lead to commands running outside the sandbox. `excludedCommands` (a `string[]`, default `[]`) takes a call out of the sandbox with no model involvement when one of your entries applies. `allowUnsandboxedCommands` (a `boolean`, default `true`) lets the model request unsandboxed execution by setting `dangerouslyDisableSandbox: true` in the tool input, and Claude Code evaluates permissions for that request.

```typescript
sandbox: {
  enabled: true,
  excludedCommands: ["docker *"],
  allowUnsandboxedCommands: true
}
```